# Help desk questions: signing in to built-in connectors in Claude Desktop on 3P

Claude Desktop on third-party (3P) deployments bundles three MCP servers, known as built-in connectors. These answers cover access and credentials.

**Which connectors ask me to sign in?**
Microsoft 365 and GitHub do, and you sign in from the app. The first (`microsoft365`) uses Microsoft Graph to reach Outlook mail and calendar, OneDrive, SharePoint and Teams. The second (`github`) reaches repositories, issues, pull requests and other GitHub data on either github.com or GitHub Enterprise Server.

**Why is there no sign-in for web search?**
The third connector (`websearch`) has no user sign-in. It searches through Brave, Tavily, Exa or a search endpoint hosted by your organization, and your administrator supplies the search key with a helper script.

**Where are my tokens kept?**
They are stored on your device in encrypted form. One case differs: if you sign in to GitHub with GitHub CLI, GitHub CLI holds the token instead.

**What does Disconnect do?**
**Disconnect**, in connector settings, signs you out of that connector. It leaves you signed in to GitHub CLI.

**Can I turn on a built-in connector that I do not see?**
No. Only an entry in the `managedMcpServers` managed configuration activates a built-in server, so ask your administrator.

**Can I delete one that I do not use?**
No. A built-in server that an administrator deployed cannot be removed by a user. For Microsoft 365 or GitHub you can still use **Disconnect** to sign out of the connector.